**I'm new to Checkout.com and saw its plugin in the Claude marketplace. I assumed I could just ask about payments in ordinary sentences rather than learning a query syntax. Is that right?**

Yes, according to its Claude marketplace listing. The listing says that the Checkout.com MCP, its name for what the plugin supplies, "provides direct access to the documentation, guidance, and operational tools for onboarding and investigating payments in natural language." That covers two kinds of work: onboarding, where the documentation and guidance help with getting an integration started, and investigating payments, where the operational tools let you query payment data and statuses.